**A turn cut off when the hook waits for its runner**

A session's turn can be cut off midway because the runner executing it and the session's Claude process were both stopped. In Claude Code self-hosted environments, which Team and Enterprise plans have in public beta, this happens when the hook for on-demand runners starts `claude self-hosted-runner` on the orchestrator's own host and stays alive for it, either by running it in the foreground or by calling `wait`. The orchestrator ends that `spawn-runner` hook and the processes beneath it at the `--hook-timeout` limit, whose default is 60 seconds.